Model switches, where a router or fallback moves a conversation from one model to another, need a review when you migrate to Claude Fable 5.2. The reason is that most models can't read the thinking blocks, which carry the model's reasoning, that Claude Fable 5.2 produces. For each route in your system, check whether the switch keeps that reasoning. The route back to Claude Fable 5.1 does not: the blocks are dropped, and no error tells you that it happened.